Three traits go together in one of the two ways to use Claude through a Google Cloud project: a new Anthropic organization exists for the project, rate limits are under Anthropic's management, and the Claude API is operated by Anthropic. A developer who wants that arrangement is looking for Claude Models on Google Cloud (Anthropic managed), as opposed to the Google managed offering.